A policy writer at an agency wants Claude beside her Word drafts and plans to install it herself from the public add-in store. Her help desk tells her that this route is closed and passes the request to the Microsoft 365 administrator.

The help desk is right. Microsoft 365 Government tenants can't use the public add-in store, so Claude for Microsoft 365, the Office add-in for Excel, Word, and PowerPoint, reaches users of Claude for Government through the administrator. The add-in is in early access in Claude for Government.

The administrator deploys it with the manifest, a small XML file that tells Office where to load the add-in from. He downloads the manifest from the agency's Claude for Government host, uploads it in the Microsoft 365 admin center, and assigns it to users, including the policy writer.